An engineer at a parcel delivery company routes support tickets through several Claude models with one shared prompt of 1,500 tokens. Repeated requests get cheaper on Claude Sonnet 4.6, yet nothing changes on Claude Haiku 4.5.

The difference comes from prompt caching, the Claude API feature that reuses a stored prompt prefix. Each model sets a minimum cacheable prompt length. Claude Opus 4.8, Claude Opus 4.1, Claude Sonnet 5 and Claude Sonnet 4.6 require 1,024 tokens. Claude Mythos Preview and Claude Opus 4.7 require 2,048 tokens. Claude Opus 4.6, Claude Opus 4.5 and Claude Haiku 4.5 require 4,096 tokens. A 1,500-token prompt clears the Claude Sonnet 4.6 threshold but falls far below the one for Claude Haiku 4.5, and it would also be too short on Claude Opus 4.7. The engineer should compare the prompt length against each model's own number before expecting cache hits.